An indie developer, Dashiell, is promoting his note-taking app on Reddit. One ad was turned down and he doesn't know why, and a teammate may have altered a budget last week without telling him.

The `reddit-ads` component of Social Ads by OG, a plugin in the Claude marketplace, addresses both problems. Its listing says it covers Reddit ad accounts, campaigns, ad groups and ads with their status and rejection reasons, so the turned-down ad comes with its reason. It also covers performance reports and change history, where the budget question belongs. For fixing things, the component lists pausing, budgets and edits, along with posts. Because the plugin works on Dashiell's live account, any account change he requests through Claude shows a preview first.